Marisol runs a commercial cleaning company and wants more customers like the three she enjoys working with most. She wonders whether she has to pay for a data service before Claude can help her find them. The lead-finder skill in Anthropic's Small Business plugin, published in the anthropics/knowledge-work-plugins repository on GitHub, answers that with two ways of sourcing look-alike companies, meaning businesses that resemble her existing good customers. When the Apollo connector is set up, Apollo is the primary path. When it is not connected, the skill falls back on web research. Its sourcing guide says of the two paths, "Both produce a real list." Marisol can therefore ask for leads today without Apollo, and the result is intended to be a usable list of companies either way.